The Claude-Agent token indicates that a hosted Claude agent is driving the browser behind a web request. Such requests, produced by agentic browser use in Claude products such as Claude Duet, come from a real browser that runs on Anthropic's infrastructure. The browser sends its own User-Agent header, and Claude-Agent is added to that header instead of replacing it.